**Turning on citations for retrieved text in Go**

A developer who passes retrieved passages to the Claude API as `search_result` blocks and wants cited text in the reply enables citations on the search result block itself. With the Anthropic Go SDK, that means giving the `anthropic.SearchResultBlockParam` a `Citations` value in which `Enabled` is `anthropic.Bool(true)`. The type of that value is `anthropic.CitationsConfigParam`.

```go
&anthropic.SearchResultBlockParam{
    Source:    "https://docs.example.com/auth",
    Title:     "Authentication",
    Content:   []anthropic.TextBlockParam{{Text: "Send the API key in the Authorization header."}},
    Citations: anthropic.CitationsConfigParam{Enabled: anthropic.Bool(true)},
}
```